Two paths cover creating, reading, changing and listing workspaces. On /v1/organizations/workspaces, a POST creates a `Workspace` and a GET returns `SyncPage[Workspace]`. On /v1/organizations/workspaces/{workspace_id}, a GET reads one `Workspace` and a POST updates it and returns it. The Anthropic Python SDK maps these requests, in that order, to `create(**params)`, `list(**params)`, `retrieve(workspace_id)` and `update(workspace_id, **params)` on `client.organization.workspaces`.

```python
# client is the SDK client; params holds keyword parameters
workspaces = client.organization.workspaces
updated = workspaces.update(workspace_id, **params)  # Workspace
```